Three people work on a climbing gym's route database. One tests with cURL, one uses the `ant` CLI, and one writes the Python service. Each wants Claude's replies in the same fixed layout, and they expect to learn three different request formats.

One is enough. For Claude structured outputs with a raw JSON schema, all three tools nest the request identically: `output_config` holds `format`, which holds `type: "json_schema"` and `schema`. The `schema` value is the JSON schema object, with `type`, `properties`, `required` and `additionalProperties`.

```json
"output_config": {
  "format": {
    "type": "json_schema",
    "schema": {
      "type": "object",
      "properties": {"grade": {"type": "string"}, "overhang": {"type": "boolean"}},
      "required": ["grade", "overhang"],
      "additionalProperties": false
    }
  }
}
```

cURL sends this in the JSON body, `ant messages create` takes it as YAML, and Python passes a dict as `output_config=` to `client.messages.create()`.